`key_profile_mismatch` can interrupt a platform's attempt to attach a customer's key in Enterprise Frontier Safeguards (EFS) on Claude Platform. The platform can delete the external key and add the customer's key again when two conditions hold: the external key's `user_profile_id` is wrong or missing, and no workspace uses the key. The field is spelled `userProfileId` in Java, `userProfileID` in PHP, and `UserProfileID` in C# and Go.